**`--allowedTools` in the Claude Code GitHub Action**

`--allowedTools` pre-approves tools for a run of the Claude Code GitHub Action. Its value is a comma-separated list of tools, and it is passed inside `claude_args`, the input that forwards CLI arguments to Claude Code. The hyphenated alias `--allowed-tools` also works. In the example, `TOOL_A` and `TOOL_B` are placeholders for the tools you want approved.

```yaml
claude_args: "--allowedTools TOOL_A,TOOL_B"
```